Pattern matching on free text is the weakest part of a wine cellar app for Mac. It asks Claude for a grape variety and a serving temperature, then hunts through the sentences for a name and a number. A typed Swift value would remove that step.

Claude for Foundation Models, the beta Swift package for using Claude through Apple's Foundation Models framework on the OS 27 betas, returns such values through Claude's structured outputs. The developer marks a type `@Generable`, describes each field with `@Guide(description:)`, and names the type in `generating:` on the `LanguageModelSession`:

```swift
@Generable
struct Pairing {
  @Guide(description: "Grape variety") var grape: String
  @Guide(description: "Serving temperature in Celsius") var temperature: Int
}

let response = try await session.respond(to: "Suggest a wine for roast lamb.", generating: Pairing.self)
print(response.content.grape)
```

`response.content` is a `Pairing`. The chosen model's capabilities must include structured output, as those of all compiled-in `ClaudeModel` constants do.